**Why a one-year token can't create Claude Code cloud sessions**

A team with short-lived CI runners might look to the one-year token from `claude setup-token` for creating Claude Code cloud sessions, including sessions in self-hosted environments, which Team and Enterprise plans have in public beta. That token is limited to inference, so it lacks the permission the job needs. Ephemeral runners have no long-lived token for this purpose today, because the server enforces a 30-day cap on the scope for cloud-session control, named `user:sessions:claude_code`.